A real-estate listing writer reuses an OAuth helper from an older project. The helper adds `scope` to every token request and loads its identity JWT once at startup. The developer is adapting it to renew each brokerage's Claude credential.

Both habits need to change for Linked billing, in the Claude Platform OAuth beta. A refresh request carries no `scope` parameter. The client assertion, the JWT from your identity provider that authenticates your app, is read again from its file for every refresh. In Python, with placeholders for the client ID and stored token:

```python
import os
from pathlib import Path

refresh_token = "..."  # from your secret store
request = {
    "grant_type": "refresh_token",
    "refresh_token": refresh_token,
    "client_id": "clid_01ABcDeFgHiJkLmNoPqRsTuV",
    "client_assertion_type": "urn:ietf:params:oauth:client-assertion-type:jwt-bearer",
    "client_assertion": Path(os.environ["CLIENT_ASSERTION_FILE"]).read_text().strip(),
}
```

This body is built anew each time and posted as JSON to `https://auth.claude.com/v1/oauth/token`.